**My grading instructions for Claude's open-ended answers are pretty vague. Is there an example of a detailed one?**

The workout item in the Claude Cookbook recipe "Building evals" (March 3, 2024) is a good model. The question asks Claude to design a workout, and the golden answer (the instructions that the grader checks the output against) sorts content into three groups:

- **Required:** 50 or more reps of pulling leg exercises, 50 or more reps of pulling arm exercises, and ten minutes of core.
- **Optional:** stretching or a dynamic warmup.
- **Forbidden:** any other meaningful exercises.

It also names examples on both sides of the line. Deadlifts count as pulling leg exercises, while squats do not because they are a pushing exercise. Rows count as pulling arm exercises, while presses do not, for the same reason.